**Trying a different direction without losing your Claude Code conversation**

To explore another approach while keeping the conversation as it is now, split it at the current point with `/branch [name]`. You move into the new branch, the original is preserved, and `/resume` takes you back to it. Pick `/fork` when the copy should run as its own background session and you don't want to switch into it. For a side task that a subagent handles and reports back into the current conversation, use `/subtask`.